Some plugin reloads in Claude Code would invalidate the prompt cache, meaning the next message re-reads the whole conversation instead of using the cached copy. To accept that cost and apply the pending plugin changes regardless, add the force option to the `/reload-plugins` command. It can be written as `--force` or, without dashes, as `force`.

```text
/reload-plugins --force
```